**Q: Zoom says "Refresh token invalid." with code 4711. I assume the refresh token was revoked and I need the newest one?**

That assumption fits a different code. The Zoom plugin for Claude describes Zoom OAuth error 4711 in its `oauth-errors.md` reference as a scope problem: the token's scopes do not match the client's scopes. Scopes are the permissions attached to a token or app. The recommended fix is to compare the token scopes with the client scopes and verify that there is no mismatch between them.

Revocation has its own code, 4741 ("The token has been revoked."), and that is the error for which the reference says to use the most recent token from the latest authorization.